Where in the create call do site limits go? That is the sticking point for a Python developer writing a weather-model explainer that should search only product docs and arXiv, and should never open an advertising host.

In Claude Managed Agents (beta header `managed-agents-2026-04-01`), the limits travel in the `tools` argument of `client.beta.agents.create`. The list holds one toolset object of type `agent_toolset_20260401`, and its `configs` list holds an entry per tool, identified by `name`:

```python
client = Anthropic()

agent = client.beta.agents.create(
    name="Forecast Explainer",
    model="claude-opus-5-6",
    tools=[
        {
            "type": "agent_toolset_20260401",
            "configs": [
                {"name": "web_search", "allowed_domains": ["docs.example.com", "arxiv.org"]},
                {"name": "web_fetch", "blocked_domains": ["ads.example.com"]},
            ],
        }
    ],
)
```

Here `web_search` reaches only the two allowed hosts, while `web_fetch` never reaches `ads.example.com`. An entry accepts `allowed_domains` or `blocked_domains` but not both, with up to 64 domains.